An admin deploying Claude Cowork to an enterprise does not need to pause identity, connector or deployment work while the security team evaluates the product. The security review can run alongside the other steps of the technical setup, which is Phase 1 of the rollout. To give reviewers their material, the admin builds a review packet from two resources that Anthropic provides: the article titled "Use Claude Cowork safely" and the Anthropic Trust Center.